Five kinds of content block delta are defined in the Claude Messages API, so code that handles these deltas has five cases to cover. Text has `TextDelta`, input JSON has `InputJSONDelta`, citations have `CitationsDelta`, thinking has `ThinkingDelta`, and signatures have `SignatureDelta`. The union that gathers these object types is named `RawContentBlockDelta`.